**Replacing the mock merchant with your own backend**

To connect the hosted merchant agent of anthropics/commerce-agents to your own systems in place of the retail example's mock merchant, you supply your backend and memory store, then start the resulting server with the `"streamable-http"` transport. A `memory_write_filter` and a `MerchantAgentConfig` can be handed over as well. All of this goes through `build_server`, imported from the `merchant_mcp_server` module of merchant-mcp-server:

```python
from merchant_mcp_server import build_server

server = build_server(backend=MyMerchantBackend(), memory_store=MyMemoryStore())
server.run(transport="streamable-http")
```